`.spend_limits`, under `client.beta.organization` in current Anthropic SDK releases, is a set of endpoints for Claude Enterprise organizations. They call it with a scoped key created by the primary owner in claude.ai. Some Claude Console organizations can use it through an early-access preview, authenticating with their admin credential instead. The preview lets them set, read, list and delete spend limits on their organization and on its workspaces.